**`sandbox_egress_restricted` (Claude API, Create Federation Rule)**

`sandbox_egress_restricted` is an error code that the Claude API can return from `POST /v1/organizations/federation_rules`, the endpoint that creates a federation rule. A federation rule binds an external OIDC identity to Anthropic so that an OAuth access token can be minted for it. The code comes with HTTP status 403, and it is read from `error.details.error_code` in the response body. It is the one endpoint-specific code listed for Create Federation Rule, although the general HTTP errors of the Claude API can also occur.